Position `A` in Claude's mixed-TTL prompt cache billing is the token count at the last cache hit, and it sets how many tokens are billed as cache reads. An exception applies in requests that combine 1-hour and 5-minute lifetimes. A hit on an entry that was cached with a 5-minute TTL doesn't count toward `A` if a 1-hour `cache_control` block after it is a cache miss.